The decision framework in Anthropic's StockPilot workshop arranges three ways of giving an agent a capability along one scale. At the cheaper, weaker end is the tool call: one function, stateless and deterministic. In the middle is the skill, a set of instructions that the agent reads on demand. At the end with more power and more cost is the subagent, a separate agent that has its own context window and its own goal.